**Reading or changing a single organization plugin from Go**

When the plugin ID is already known, the path /v1/organizations/plugins/{plugin_id} addresses that organization plugin. Reading it uses GET, and changing it uses POST, not PUT or PATCH. Either way the result is an `*anthropic.BetaPlugin`. In Anthropic's Go SDK, the read is the beta method `Get` and the change is the beta method `Update`, both found on `client.Beta.Organization.Plugins`, with the plugin ID passed as a string right after the context.

```go
client.Beta.Organization.Plugins.Get(ctx context.Context, pluginID string, params anthropic.BetaOrganizationPluginGetParams) (*anthropic.BetaPlugin, error)
client.Beta.Organization.Plugins.Update(ctx context.Context, pluginID string, params anthropic.BetaOrganizationPluginUpdateParams) (*anthropic.BetaPlugin, error)
```